Claude never receives `tool_reference` blocks that a developer deletes from an async call's progress update or late result in the Claude Messages API. If the blocks could matter to Claude, deletion is the wrong choice. The better route puts them, with no other content, in a single final result for that call, while the wait tool stays in `tools` and the remaining calls may continue as async calls. This edit is known as turning the call into an ordinary call.